**The roughly five-minute threshold**

Roughly five minutes is the running time to stay within if you want environment setup to be cached for Claude Code cloud sessions, the sessions that run on cloud infrastructure. The threshold applies to the setup script, which is configured in the cloud environment along with network access and environment variables. If your setup script isn't being cached, check how long it takes, because finishing within about five minutes is a condition for caching.